**Beta values sent by `drop_block_probe.py`**

`drop_block_probe.py`, the Python script that tests whether thinking blocks survive replay on preserved-thinking models such as Claude Fable 5.2, always sends the `thinking-binding-controls-2026-08-01` beta value. No flag is needed for it. Any other beta that your production requests carry is added with `--beta <value>`. On the Claude API, the bare command without extra betas is enough.

```text
python3 shared/preserved-thinking-migration/drop_block_probe.py --self-test --model <the target model id> --yes --beta <value>
```